In Anthropic's Small Business plugin, the report-builder skill converts an owner's loose description into a spec that follows the format in `reference/report_spec.md`. The spec has five fields. Metrics are each named, with a formula and a source. Grouping is by location, product, customer, channel or rep. Comparison is versus the prior period, last year or a target. Period is the window that each run covers. Cadence is one-off, weekly, monthly or quarterly.